**Which Vercel seat and scope to use for Claude**

Before connecting Vercel to Claude Tag, an admin has to decide which Vercel account issues the credential and what it covers. A personal account is the wrong scope. Use a team member seat dedicated to this purpose, and set the scope to the team. The result is the Vercel access token that goes into the Claude Tag Vercel connector's form.